The certificate choices for an MCP tunnel in Claude Enterprise are named "your own server certificate", "your own CA" and "setup token". Each one is a way to give the tunnel stack's proxy, `mcp-proxy`, a server certificate from a certificate authority (CA) that the tunnel trusts. Consider them in that sequence and stop at the first one whose condition matches your deployment. They differ in where the CA key lives. With your own server certificate the key stays out of the deployment, while the second and third choices both put it in the deployment.